**Q: What's the recipe for reshaping a retrieval-style agent so it fits the Claude Batch API?**

The Claude Cookbook's cost-optimization guide (August 9, 2026) makes four moves, because batch requests must be independent and single-shot:

1. Pre-fetch every record the loop could have asked for.
2. Inline those records into one request per task (one per claim in its example).
3. Keep an explicit cache breakpoint, `"cache_control": {"type": "ephemeral"}`, on the shared system prompt. Cache hits inside a batch are best-effort.
4. Attach only the terminal tools, meaning the ones that record the decision.

Its ten claims went out as one batch of ten requests on medium-effort Sonnet and scored 9/10 in both trials, so rerun your eval after reshaping.